Stall applications for a regional farmers' market network come as PDFs from dozens of towns. The developer extracts their text, but the result is a stream of labels that doesn't show where boxes and signature lines sit on the page.

When inputs can be rendered as images, an Agent Skill (instructions in `SKILL.md` plus bundled scripts) can have Claude analyze them visually. Claude's vision capabilities help with layouts and structures. The Skill's instructions can read:

````markdown
## Form layout analysis

1. Convert PDF to images:
   ```bash
   python scripts/pdf_to_images.py form.pdf
   ```

2. Analyze each page image to identify form fields
3. Claude can see field locations and types visually
````

One piece of work remains with the developer: `pdf_to_images.py` is not provided, so the Skill author has to write that conversion script.